Claude for Government, which Anthropic made generally available to federal and state agencies on September 30, 2026, can be bought from Anthropic itself. Procurement officers can contract with Anthropic directly and award on general-availability terms. An agency does not need a separate relationship with a cloud provider in order to get started with the platform.